**Where the Sketch MCP server runs**

The Sketch MCP server, which lets Claude work with Sketch designs, is built in to the Sketch Mac app. It runs locally, on the user's own device, and it works with any open document. The Sketch listing on the Claude marketplace describes it this way and tells users to have Sketch running with a document open before they start the server.